Teams running Claude Mythos Preview who need it to read live webpages or PDFs can get the web fetch tool on the Claude API and Microsoft Foundry. The tool's general platform list is longer and adds Claude Platform on AWS and Claude Models on Google Cloud (Anthropic managed), with stable status on all four. Both basic fetch and dynamic filtering, where Claude filters fetched content with code, are covered, although Azure-hosted Microsoft Foundry deployments are limited to basic fetch.